**A user types something while Claude's tool is running**

In a chat application built on the Claude API, a person may send another message before a tool has returned. That message cannot be slotted into the history between the assistant turn that requested the tool and the user turn that reports the result. Whatever comes right after the `tool_use` message has to be the one containing its `tool_result` blocks. For async tools, the requirement covers the first `tool_result` block of each call, and subsequent blocks for that call belong in later messages.